**Tunnel access control and Anthropic's other two duties**

Tunnel access control is one of three items that Anthropic handles for MCP tunnels on Claude Platform, a research preview that connects a workspace to private Model Context Protocol (MCP) servers. The second is validating your CA certificate before connecting to your proxy, the routing component that runs in your network. The third is ensuring that Claude sends requests only to tunnels owned by your organization. The shared responsibility model assigns all three to Anthropic.